# Briefing note for Claude Team plan admins: Fable 5.2 launch resets

A Team organization with both seat types will see two different outcomes from the Claude Fable 5.2 launch on November 9, 2026. Both involve Fable limit resets, each of which restores usage spent on Fable 5.2, Fable 5.1, and Fable 5.

**Premium seats.** The number of resets is one for a paid subscription under six months old, two for six to 12 months, and three for more than 12 months. Length is counted at launch from the organization's first paid bill, not from each person's start date. Suppose the organization first paid in March 2026, about eight months before launch. Every eligible premium seat gets two resets, whether its holder joined in March or in October. Gaps, pauses, and plan changes since that first bill don't restart the count. These resets last until March 8, 2027 at 11:59 pm PT.

**Standard seats.** Tenure makes no difference here. Each eligible standard seat receives one reset alongside a week of included Fable models, capped at 50% of weekly usage limits. That reset expires much sooner, on November 16, 2026 at 11:59 pm PT.

**Who qualifies for a reset.** Two conditions must both be met before November 9, 2026 at 10:00 am PT: the organization's paid billing was in place, and the seat holder had joined the organization. An employee added on November 10 gets no reset. An organization on a self-serve Team trial satisfies the billing condition, because those trials count as paid.